**Automated prompt tests for Claude: what can I check with them?**

The practice you are describing is prompt evaluation, which means measuring a prompt's effectiveness through automated testing. It lets you do three things:

- Test Claude's outputs against expected answers.
- Compare different versions of the same prompt.
- Review outputs for errors.

Suppose you have rewritten a prompt and want to know whether the rewrite helped. You can test the old and new versions against the answers you expect, compare how each one does, and look through the outputs for mistakes before choosing which version to keep.